New hires at a chain of veterinary clinics keep asking which Claude add-ons the company provides, and the intranet page that answers them is edited by hand. The developer behind it wants a script that prints the current list.

The Plugins API covers this for Claude Enterprise organizations; it is unavailable to Claude Console organizations and to those with HIPAA readiness enabled. A plugin is a package that extends Claude, and a marketplace is a container of plugins. With an Enterprise Admin API key carrying `read:plugins` in `ANTHROPIC_API_KEY`, the Python SDK lists plugins in the organization's own marketplaces, newest first:

```python
client = anthropic.Anthropic()

plugins = client.organization.plugins.list(owner_type="organization", limit=20)

for plugin in plugins:
    print(f"{plugin.id}: {plugin.name}")
```

The loop requests further pages by itself, so `limit=20` is the page size and not a cap on the total. Plugins that Anthropic publishes are not in this inventory.